Suppose the key that a C# program must use for Claude is stored in a variable called `MY_API_KEY`. The program can read that variable and hand the value to the Anthropic SDK client, which keeps the key out of the code. An unset variable needs attention: assigning null still counts as setting the key, and it stops the client from reading an `ant auth login` profile. Throwing on null makes the missing variable visible. The property involved is `ApiKey`, to be set only when one specific key is required.

```csharp
AnthropicClient client = new() {
    ApiKey = Environment.GetEnvironmentVariable("MY_API_KEY") ?? throw new Exception("MY_API_KEY is not set")
};
```